The Messages API default for adaptive thinking is on: Claude determines for each request whether to think and for how long. Two `thinking` values change the state. `{"type": "adaptive"}` turns it on where it is off by default, and `{"type": "disabled"}` turns it off, but only on models that accept that value. With the Python SDK:

```python
response = client.messages.create(
    model="claude-opus-5-6",
    max_tokens=16000,
    thinking={"type": "adaptive"},
    messages=[{"role": "user", "content": prompt}],
)
```